**Comparison: traditional workflow tools and Tasklet**

Anthropic's case study of Tasklet, a startup whose automation agents run on Claude, contrasts the product with most workflow automation tools.

| | Most workflow tools | Tasklet |
|---|---|---|
| User's role | Map every branch and handle every edge case | Describe what the agent should do |
| Who decides the steps | Predefined logic | The model, reasoning through the workflow |
| Time to a working automation | Days or weeks for a traditional build | Minutes, according to users |

Leaving the steps to the model was a deliberate decision by the Tasklet team. CEO Andrew Lee, who also co-founded Firebase, framed it as a question: "What if the workflow goes away and you just let the agent reason about what to do?" He acknowledged the past argument that models weren't smart enough for this to be reliable, then added, "But the models are smart enough now."

Customers used the approach for competitor monitoring, deal desk pipelines, multi-source research, intelligent email triage and revenue reconciliation across tools like Stripe and Ramp. In under a week, one customer put together an entire multi-agent venture capital firm back-office system. Five months after launch, the case study reports, users were adding roughly 2,000 agents a day, and thousands of customer agents were making 450,000 tool calls per day.

The design also shaped Tasklet's plans. Its roadmap was a bet that each model improvement from Anthropic would make the product better with no rewrite. Near-term work included team workspaces, shared agents and faster, cheaper computer use. Further out was what Lee called the "Cloud Agent OS," a primary workspace where business users reach other software through agents instead of moving between interfaces.